**Q: We haven't built every member of Claude's computer use toolset yet, and `zoom` isn't possible on our setup. What's the clean way to ship?**

Withhold what you can't support. All members of `computer_toolset_20260801` are enabled by default, `zoom` included. If your environment can't produce zoom images, turn the member off through `configs`, the per-member settings on the toolset entry, instead of leaving it on and answering with errors:

```json
{
  "type": "computer_toolset_20260801",
  "configs": { "zoom": { "enabled": false } }
}
```

Members that you omit from `configs` keep their defaults. Keep a fallback in your dispatcher as well: if Claude calls a member that you have withheld or don't implement, return a `tool_result` with `is_error: true` for that block.